**Amazon Bedrock regions without a 5.6 profile**

In the EU, Japan and Australia, Claude Code 2.1.354 (December 21, 2026) left Amazon Bedrock users on an older Opus and Sonnet for as long as those regions lack a 5.6 profile. Naming a full model ID like `claude-opus-5-6` behaves differently: where the region has no profile for it, the request can go to the `global.` profile. To stay in your region, map the ID to a regional profile in `modelOverrides`. To send every model to global profiles instead, set `ANTHROPIC_BEDROCK_REGION_PREFIX=global`.